**Q: I'm trying to make my Claude-powered app faster using my eval. Should I just change one thing per round like I did for quality?**

When latency is the goal, one change per round is the weaker tool. Hill-climbing (run the eval, change something, rerun, compare) handles a single lever at a time. A dedicated latency search works differently. First it measures the model, the `effort` setting and thinking together, as combined configurations. Then it takes the best of those configurations and tries the remaining changes on them in combination. A loop that edits one thing per round has no way to test combinations like that, so plan the latency search before you plan any hill-climb rounds.